Automatic retries are on by default in the Claude SDKs and the `ant` CLI: a failed request is sent again without any action from your code. With a Plugins API upload, one call can send the files up to three times, and only the last response is visible. An earlier attempt might have stored the upload even if that response says nothing was stored. When the last response is a `429`, or a `409` with no `error_code`, find out whether the upload was stored before resending.